**I'm new to managing Claude Tag in Slack with Terraform. The workspace resource has something called `sources`. What's in there, and can I write to it?**

The `anthropic_beta_claude_tag_slack_workspace` resource in the Anthropic Terraform provider, which is in public beta, represents a Slack workspace your organization has connected. Its nested `sources` schema is organized by setting, with a separate entry for each one. Among those entries are `sources.guest_policy`, `sources.instructions`, `sources.model` and `sources.reply_mode`, along with `sources.enabled` and `sources.environment_id`.

Every attribute documented under these entries is marked read-only, so you don't assign values to them in your configuration. The values you want a workspace to keep, such as its `model` or `guest_policy`, go in the resource's `settings` instead.